**Q: I've run OpenTelemetry pipelines before, so I just need the specifics. Which variables does Claude Code need when metrics go missing, and how do I probe the endpoint?**

Three variables are listed as required in the troubleshooting guide of the anthropics/claude-code-monitoring-guide repository. `CLAUDE_CODE_ENABLE_TELEMETRY` should be 1, `OTEL_METRICS_EXPORTER` should be `otlp`, and `OTEL_EXPORTER_OTLP_ENDPOINT` should be your collector endpoint. Echo each one to see its value:

```bash
echo $CLAUDE_CODE_ENABLE_TELEMETRY  # Should be 1
echo $OTEL_METRICS_EXPORTER          # Should be otlp
echo $OTEL_EXPORTER_OTLP_ENDPOINT    # Should be your collector endpoint
```

To check that the OTLP endpoint is accessible, the guide sends a verbose curl request to port 4317 on localhost:

```bash
curl -v http://localhost:4317
```